# Retrieving One Version of a Skill in the Claude API

The beta Skills API in the Claude API addresses skills and their versions separately. A skill has its own identifier, and each version of that skill can be looked up individually. The endpoint for that lookup is Get Skill Version:

```
GET /v1/skills/{skill_id}/versions/{version}
```

Two path parameters, both strings, select what comes back.

The first, `skill_id`, is the skill's unique identifier. A typical value looks like `skill_01JAbcdefghijklmnopqrstuvw`. The format and length of these IDs may change over time, so that sample shows what an ID looks like today and is not a pattern to validate against.

The second, `version`, picks a version within the skill. It accepts a version ID or the literal word `latest`, which stands for the skill's most recent version. One exception applies: a request that carries the `skills-2025-10-02` beta header identifies versions by their Unix epoch timestamp instead, for example "1759178010641129".

A successful call returns a `BetaSkillVersion` object. An example response with status 200 looks like this:

```json
{
  "id": "id",
  "created_at": "2024-10-30T23:58:27.427722Z",
  "description": "description",
  "name": "name",
  "skill_id": "skill_01JAbcdefghijklmnopqrstuvw",
  "type": "skill_version"
}
```

Six fields appear in that example: `id`, `created_at`, `description`, `name`, `skill_id` and `type`. The `created_at` field holds a timestamp, `skill_id` carries a skill identifier of the same kind used in the path, and `type` has the value `"skill_version"`.